`estimated_cost.amount` in the Claude Code Analytics API is expressed in US cents, not dollars. It gives the estimated cost for one Claude model within a record's per-model `model_breakdown` array. The companion field `estimated_cost.currency` is the currency code and is always `USD`, which does not change the unit of the amount. The object below therefore stands for $1.13:

```json
"estimated_cost": {
  "currency": "USD",
  "amount": 113
}
```